Twenty strict tools was the most that a request to Claude 5.5 and earlier models could include. Claude Opus 5.6 allows 256, and it is not subject to the limits on union-type and optional parameters. This does not make every schema acceptable, since the remaining JSON Schema limitations are still in force. What rose on Claude Opus 5.6 are the complexity limits for strict tool use and structured outputs.